**Q: Is Claude Desktop the "MCP client"? I keep calling it that and a coworker keeps correcting me.**

Your coworker has the terminology right. In the Model Context Protocol (MCP), Claude Desktop is an MCP host, the AI application that coordinates and manages clients. An MCP client is a component that maintains a connection to an MCP server and obtains context from that server for the MCP host to use.

A client therefore has two jobs: it keeps up a dedicated connection to its corresponding server, and it gets context from that server on the host's behalf. The host creates one client for each server, so a single application such as Claude Desktop or Claude Code can be managing several MCP clients.